A hobbyist game developer wants his own typed command in Claude Code that opens a small panel with clickable controls and keyboard shortcuts. He isn't sure where a command gets declared, where it gets handled, or what to do if the panel can't appear.

The Replay Theater mod in anthropics/claude-code-playground shows each of these patterns. Its slash command, `/replay`, is registered from `session.start` and handled in `command.run`. Its panel is a `Pane` with `Button` elements (Prev, Next and Close) and hotkeys (`n`, `p`, `c`).

If the terminal can't place a pane, the mod falls back to the `AbovePrompt` band, the area above the prompt, and draws the replay there. That fallback is untested, because both widths the authors tried, 80 and 120 columns, placed the pane.